**Allow with no check** is one of three cases in which Anthropic doesn't refuse an oversized claude.ai upload under Inference hooks file checks (beta, Claude Enterprise). The other two are shadow mode and being outside the rollout percentage. A covered file above the organization's size limit never produces a file frame, the request that goes to the AI security server, so the server can't check it. The default is for Anthropic to refuse such a file, and in the three cases named here it goes through unchecked instead.